# Code review: `web_fetch` settings for a listed agent

The change under review ports a web tool configuration from the Messages API to Claude Managed Agents (beta, `managed-agents-2026-04-01` header). It belongs to an agent listed in the `predefined_agents` list of `subagents` in a multiagent session. The agent that the session runs already sets `allowed_domains`, the only reachable hosts, to `example.com`. This fragment shows the domain field proposed for the listed agent's `web_fetch` entry:

```json
{"blocked_domains": ["api.example.com/*", "bücher.example.com"]}
```

**Path on the first entry.** `web_fetch` domains in Managed Agents cannot include a path. Write `api.example.com`.

**Unicode in the second entry.** The Messages API accepts Unicode entries while recommending against them, but Managed Agents lists must be ASCII. Replace this name with its `xn--` (Punycode) form.

**Scope of the block list.** The author's description says that this agent may fetch any site except these two. That is incorrect. A listed agent that sets `blocked_domains` keeps the session agent's `allowed_domains` and blocks hosts within it, so this agent stays inside `example.com` and its subdomains. Switching to its own `allowed_domains` would not open more sites either: it would reach only the hosts covered by both its list and the session agent's list.

**Planned growth.** A follow-up ticket proposes importing 100 blocked hosts. The field names match those of Messages API domain filtering, but each Managed Agents list is capped at 64 domains, so that import would be rejected.

**Leftover settings.** The author asked where `max_uses`, `citations`, and `cache_control` should go. The agent toolset does not offer them for the web tools, so they are left out of the port.

The corrected field, before the Punycode entry is added:

```json
{"blocked_domains": ["api.example.com"]}
```